Before sending a prompt to an AI coding tool, a developer can ask whether a human colleague would understand it. When the answer is no, the fix is to predict what that colleague would want to know and include it from the start. Anthropic proposes this check in its guide to scaling agentic coding across an engineering organization, where it describes clear communication with AI tools as a skill that requires practice.